Comparing fares is only half of an executive assistant's problem. He has to finish the purchase as well, and his director's meetings often move after everything is reserved. He asks whether a travel tool in Claude stops at showing options or carries the job through. The Claude marketplace listing for Otto Travel, a business travel plugin, answers this in one sentence: "Otto searches, compares, and completes the booking in the conversation, then handles the changes when plans shift." By that description, the search, the comparison and the booking itself all take place in the conversation with Claude. Later changes are covered too. If a meeting slips by a day, the assistant can ask in the style of the listing's example, "Have Otto move my Thursday flight to Friday".